Steve Neola, Senior Director of Product at Scribd, explained in Anthropic's case study why so many user uploads lacked good metadata. "When a creator uploads a document to Scribd or a deck to SlideShare, they've already done the work of creating the content," he said. "Attaching metadata like titles, descriptions, or categories is extra work for them." Scribd, Inc. went on to use Claude to generate metadata automatically.